**More tokens written than expected**

A single total does not say much when `cache_creation_input_tokens` in a Claude API response is higher than your breakpoints would suggest. Knowing how many of those tokens went into 5-minute entries and how many into 1-hour entries narrows down where the write came from. The response already carries that breakdown by cache lifetime (TTL): 5-minute writes are counted in `ephemeral_5m_input_tokens` and 1-hour writes in `ephemeral_1h_input_tokens`. Both belong to the object `usage.cache_creation`.